Build, Delay, Redirect and Backlog are the four buckets into which a proposed agent use case can fall, and only one of them moves it on to the next phase, Discover and design. Placement depends on two checkpoint answers: first whether the use case is agent-shaped, judged technically and commercially, and then whether it is ready to build. The sorting exists because most enterprise customers have tens to hundreds of agentic proposals, and cutting that list to high-value, ready candidates is the first job of Anthropic's forward deployed engineering team.